`ant apply --dry-run .` prints the plan of changes that the Claude CLI would make to Claude API resources declared in files, then exits. It applies nothing and does not write the lockfile, `claude-lock.json`. This is the command to run on pull requests, where reviewers read the plan. Its output is purely informational: the exit code is 0 even when the plan is blocked.

```bash
ant apply --dry-run .
```